The operations lead at a biotech startup is the Owner of the company's Claude organization. Several scientists have asked her to let Claude look up biomedical papers during their conversations, and she wants to make that available to the team.

The right tool is the PubMed connector, which links Claude to the PubMed database of biomedical literature maintained by the U.S. National Library of Medicine. On Claude Team and Enterprise plans, an organization Owner adds it from the admin area in four steps:

1. Navigate to Admin settings > Connectors.
2. Click "Browse connectors".
3. Click "PubMed".
4. Click "Add to your team".

This route is for organization Owners on Team and Enterprise. Individual Claude users follow a different path, through Settings > Connectors, where they find "PubMed" and click "Connect".